The prefixes 'mt-' and 'MT-' identify mitochondrial genes in single-cell RNA-seq quality control, and which one applies depends on the species. The scverse guidelines in the single-cell-rna-qc skill of Anthropic's bio-research plugin state that mouse mitochondrial genes start with lowercase 'mt-', as in mt-Nd1 and mt-Co1. Human mitochondrial genes start with uppercase 'MT-', as in MT-ND1 and MT-CO1. These genes are the ones counted toward a cell's mitochondrial percentage.